A surgeon testing an implant learns that a participant has had a serious effect that the study plan never identified. He needs to know whom to tell and how long he has.

The device-protocol example text in Section 8.4.2 of the NIH/FDA protocol template, bundled with Anthropic's clinical-trial-protocol skill (anthropics/healthcare repository), cites 21 CFR 812.150(a)(1). An investigator shall submit a report of any unanticipated adverse device effect occurring during an investigation to the sponsor and to the reviewing Institutional Review Board (IRB) "as soon as possible, but in no event later than 10 working days after the investigator first learns of the effect".

The 10 working days are an outer limit, counted from when he first learned of it. The template describes such an effect as including a serious adverse effect, life-threatening problem or death associated with a device and not previously identified in the investigational plan or application.